A connection, in the Linked billing beta feature of Claude Platform, is what linking creates. It ties a customer's Claude organization to their user profile, the record in the developer's organization that stands for that customer. The connection is owned by the customer's organization, not by the individual who approved the app. If that individual leaves, the connection stays in place.